After an open house, Terrence, a real estate agent, has six new names scribbled on a sign-in sheet and one buyer whose offer has moved forward. He wants his client database brought up to date without clicking through each record.

Under its leads and CRM jobs, the Zapier connector for Claude lets Claude add or update contacts and deals in a CRM, the system where a business tracks its customers. The listing names six of them: HubSpot, Salesforce, Pipedrive, Follow Up Boss, HighLevel, and Zoho CRM. If Terrence keeps his clients in Follow Up Boss, he can give Claude the new names to add as contacts and ask for the buyer's deal to be updated, as a one-off action from chat.